Someone building a restaurant menu-update agent read that uncapped advice runs about 4,200 to 5,900 tokens per consult and entered that figure into the product's pricing model.

The figure describes a heavier kind of work. It comes from Anthropic's hard reasoning benchmark for the Claude advisor tool (beta, header `advisor-tool-2026-03-01`), which lets an executor model get guidance from a stronger advisor model. Hard reasoning tasks draw substantially longer advisor output than lighter workloads, where 1,400 to 1,800 tokens is typical.

The benchmark is useful for sizing the savings ratio. Setting `max_tokens` on the advisor tool definition to 2048 reduced mean output roughly 7x there, and 1024 reduced it roughly 10x while truncating around 10 percent of calls. Its absolute token counts are not a universal baseline. For real numbers, the developer can read `output_tokens` on the `advisor_message` entries in `usage.iterations`.